**One page navigated to an address around 10,000 characters long. Can I pass that straight through when reporting tabs to Claude?**

Not at that length. The Claude API's browser use tool (`browser_toolset_20260801`) takes tab reports in a `browser_state` block, and the API limits each tab's `url` to 4,096 characters. The `title` has the same ceiling. Neither field may contain newlines, other control characters, or Unicode line or paragraph separators. The block as a whole can hold up to 100 tabs and 200 state changes. Bring the value within bounds before you send it, and sanitize it too: the URL is page-supplied, it's rendered verbatim, and meeting the limits is no protection against prompt injection.